Visual explanations, editable diagrams and shared documents can be made out of ideas, conversations and code, according to one plugin listing in the Claude marketplace on claude.com. The starting material may therefore be a thought, a discussion or a piece of code, and the result is produced in Whimsical. The plugin making this claim is the Whimsical plugin for Claude.